`ANTHROPIC_OPEN_TELEMETRY=false` disables OpenTelemetry tracing in the google-cloud-sdk package of Anthropic's TypeScript SDK. Native tracing support came to the client in version 0.1.0 (2026-10-14): the SDK creates spans with the app's global tracer provider when one is registered, and requests receive trace context headers from the global propagator. This setting is one of two ways to turn that off, and the other is passing `openTelemetry: false` to the client.

```
ANTHROPIC_OPEN_TELEMETRY=false
```